Behind a network proxy, an MCP server that the proxy blocks with HTTP 403 used to be retried three times when Claude Code started; version 2.1.290 dropped those retries. Users who also want to avoid the connection warm-up at startup got a way to do so in the same release, since skipping that warm-up was added to what `CLAUDE_CODE_DISABLE_NONESSENTIAL_TRAFFIC` does.